Zero data retention (ZDR) eligibility extends to data residency on Claude Platform. Data residency is the feature made of inference geo, which sets where a model runs for a request, and workspace geo, which sets where data is stored at rest. The eligibility carries one exception to keep in mind: restrictions apply to Covered Models.